Oksana replays old tasks to test new agent instructions, and two things bother her. Checking out an old commit brings back the old instructions, and the grading files sit in the repo where the agent could read them.

The example loop for Claude Code evals (JSON files holding a prompt, checks, and a starting commit called `from`) in Claude Academy's AI-native SDLC playbook handles both:

```bash
cp -r evals /tmp/evals   # once, before any run
# then, for each eval file $eval:
git worktree add -q --detach /tmp/run "$(jq -r '.from' $eval)"
rm -rf /tmp/run/evals /tmp/run/.claude
cp -r CLAUDE.md .claude /tmp/run/
git -C /tmp/run add -A && git -C /tmp/run commit -q --allow-empty -m "configuration under test"
```

The scratch checkout starts at the `from` commit. Deleting `evals/` keeps a run from coming across its own checks. The CLAUDE.md and `.claude/` of the branch being tested are copied in and committed, so the old code is worked on under the new configuration. Grading uses `/tmp/evals`, the copy made before any run.